Priya's workstation runs on a platform that needs its own build of ripgrep, the `rg` search tool. She has compiled one and installed it at `/usr/local/bin/rg`, and she wants the Claude Code sandbox to use it.

The setting `sandbox.ripgrep` points the sandbox at a ripgrep binary of her own instead of the one Claude Code uses. Its value is an object. `command` holds the path to the binary, and the optional `args` is an array of arguments to prepend.

```json
{
  "sandbox": {
    "ripgrep": {
      "command": "/usr/local/bin/rg"
    }
  }
}
```

The key has user or managed scope. Priya places it in `~/.claude/settings.json`, while an administrator supporting a fleet of such machines would deploy it through managed settings. She needs no extra arguments, so she omits `args`.